**Every night we summarize the day's support tickets with Claude, one request after another. No one reads the summaries until morning. Are we overpaying?**

That job fits the Message Batches API, which processes large batches of messages asynchronously, meaning that you submit the work without waiting on each reply. It was offered at 50 percent of the standard API cost. Anthropic opened it in beta on October 8, 2024, for processing large batches of queries in the Claude API at 50 percent less cost. As of December 17, 2024, it was available without a beta header. Since your summaries aren't read until the next day, asynchronous processing suits them.